Your prompt carries two Git instructions that a self-hosted Claude Managed Agents server won't supply for you. One is the target branch: the server tells the agent which branches are allowed only after it has refused a push, so say where to push, for example `agent/fix-tests`. The other is fetching: the server leaves a session's clone as it is and doesn't refresh it, so tell the agent to fetch newer commits.